**New to this feed. Our Access Transparency events show `safety_review` on some and `incident_response` on others. What's the difference?**

Both are values of the `reason_code` field, and both tell you that someone at Anthropic viewed your content. Access Transparency records such human views in the Compliance API Activity Feed, each with a published reason. The codes differ in why the view happened:

- `safety_review`: the view was part of an investigation into safety or usage policy.
- `incident_response`: the view happened while Anthropic was looking into an incident that affected your organization.

Neither code describes preservation. Content kept past the standard retention window has its own codes, `policy_violation_investigation` and `csae_report`.